**Q: Total beginner with the Claude Agent SDK here. What's the overall recipe for being able to roll back the agent's file edits?**

The feature is file checkpointing, and it takes three steps.

1. Enable it in your options, with `enable_file_checkpointing=True` in Python or `enableFileCheckpointing: true` in TypeScript.
2. Capture checkpoint UUIDs from the response stream. A checkpoint is a prompt that starts a turn, identified by its user message's UUID. You need the `replay-user-messages` extra argument to receive these.
3. When you want to restore, call `rewind_files()` (Python) or `rewindFiles()` (TypeScript) and pass the checkpoint UUID.

The rollback applies to changes made through the Write, Edit and NotebookEdit tools. It restores files on disk and leaves the conversation as it was.